**Q: When my earnings note says a company beat expectations or changed its outlook, what exactly do I cite? I'm working from the earnings-analysis skill in anthropics/financial-services.**

Under the citations checklist of that skill, part of Anthropic's earnings-reviewer plugin, beat/miss analysis cites a consensus source, such as Bloomberg or FactSet, for the expectations being compared against. That citation includes an "as of" date at the pre-earnings close. The company's reported results are cited to the earnings release or the 10-Q filing. For guidance, the company's own outlook, current guidance is cited to the earnings call transcript or the release, and prior guidance to the previous quarter's materials. Both guidance citations are hyperlinked.